A TypeScript or JavaScript developer who wants to call the Claude API by way of AWS Bedrock has a dedicated Anthropic library for the job. That library is called the Anthropic SDK for AWS Bedrock, and npm publishes it under the name `@anthropic-ai/bedrock-sdk`. To get it, the developer runs this command in the project directory:

```sh
npm install @anthropic-ai/bedrock-sdk
```